A workbook showing #REF! errors or circular references can be debugged by Claude from inside the spreadsheet app. The same assistant tests scenarios while leaving the model intact, builds sheets from templates, writes formulas, analyzes data and points to the specific cells behind its answers. These are the capabilities of Claude in Excel, available through the Claude add-in for Microsoft 365.